**Q: Our Claude Desktop setup uses `allowedWorkspaceFolders`, and that's the only thing switching the sandbox on. Can commands in the Code tab get at people's saved SSH and cloud logins or not?**

They can. The Claude Code 2.1.345 release of December 10, 2026 included a change for Claude Desktop admins: when only `allowedWorkspaceFolders` turns the sandbox on, sandboxed commands in the Code tab can again read saved SSH and cloud logins. Your configuration matches that condition. The word "only" is part of the rule, since the change was stated for the case where `allowedWorkspaceFolders` alone enables the sandbox. Don't assume those saved logins are hidden from Code tab commands just because the sandbox is active.